**Guarding against a double send after a crash**

A process can crash after sending a customer's refresh token and before saving the reply. Anthropic's Linked billing refresh sample (Claude Platform OAuth, beta) blocks a resend by flagging the stored record ahead of the request. The Python record includes this field:

```python
on_hold: bool = False  # True: the refresh token might have been used
```

The sample also locks each customer for the whole span between loading tokens and saving their replacements. It acts once under 10 minutes (`REFRESH_MARGIN_SECONDS = 600`) remain on the access token, so schedule it at intervals shorter than that.